The Alpic listing in the Claude marketplace, which is for managing MCP Servers and MCP Apps hosted on Alpic.ai, comes with five tools. In alphabetical order, as they appear on the listing, they are `deployment-logs`, `get-analytics`, `list-projects`, `list-teams` and `show-analytics`. Two of the five names refer to analytics, two begin with `list-`, and one refers to deployment logs.